# Design note: GitHub API access in a runner image with Anthropic-managed git

**Scope:** The runner image for a Claude Code self-hosted environment (public beta on Team and Enterprise plans), with runners started using `--use-anthropic-git-proxy` so that Anthropic serves git for their sessions.

**Decision:** Leave the GitHub CLI out of the image, install Claude Code v2.1.287 or later, and rely on the built-in `gh` that Claude Code can provide in that case.

**Credentials.** No GitHub token goes into the image for this tool. The built-in `gh` routes its REST requests through Anthropic-managed git, and Anthropic supplies the GitHub credential on its own side.

**Packages.** Add `jq` to the image. The `--jq` option depends on it.

**Command surface.** Only `gh api` exists, so instructions that mention `gh pr create` should use this REST form instead:

```bash
gh api repos/{owner}/{repo}/pulls -f title='Fix' -f head='my-branch' -f base='main'
```

The tool resolves `{owner}` and `{repo}` from the current repository.

**Environment.** Keep `CLAUDE_CODE_DISABLE_NONESSENTIAL_TRAFFIC` out of the session environment. If it's set, Claude Code doesn't provide the built-in `gh` and the session ends up with no `gh`.

**Known limit.** A correct image doesn't guarantee the tool. Whether Anthropic-managed git serves `gh` is Anthropic's decision for each individual session, and a session that isn't given it has no `gh`. To confirm that a session received it, find the `[runner:session] governed git ACTIVE` line that the runner logged for that session and look for `gh_path_shim=true`.